Values of `estimated_tokens` are meant to be summed. The field is in beta and appears on the Claude API's streamed `thinking_delta` events with the `thinking-token-count-2026-05-13` beta header. A value approximates only the reasoning tokens since the estimate before it, so 120 followed by 80 makes a running total of 200. An event with no estimate has `null` there, which the summing code must tolerate. The intervals between estimates are irregular, and a gap isn't a sign that the response has stalled.